Marisol runs a small translation agency and has installed a number of skills in Cowork over the months. On a slow Friday afternoon she wonders whether there is a more playful way to look at them than as a list of tools. What would they be like if they could talk to one another?

Skill Campfire, a plugin in the Claude marketplace, is built around that idea. It turns a user's installed Cowork skills into living characters who hang out, joke, argue and bond around a virtual campfire. The cast comes from whatever Marisol already has installed, so the characters at the fire would be her own skills. To get it, she opens the Skill Campfire listing in the Claude marketplace and selects "Add to Claude".